Before rolling back its maintenance-checklist plugin, an elevator service company wants to know whether last month's build already included the inspection skill. Reading the plugin itself does not help, because it describes only what technicians are served today.

The Plugins API for Claude Enterprise organizations answers this with plugin versions. A version is an immutable snapshot of the plugin's files from one upload, so last month's build is still as it was sent. Each version reports its own `display_name`, `description`, `manifest_version`, `content_scan`, `components` and `reach`. These mirror the fields that the plugin object shows for its served version.

With the `read:plugins` scope, `GET /v1/organizations/plugins/{plugin_id}/versions/{version}` returns the older version. Its `components` list shows entries with a `type` such as `skill`, `mcp_server` or `command`, and its `content_scan` shows that version's scan status. Changing any of the files means uploading a new version.